**Where in the report do I put the chart of all the setups we ran, and where does the lever table go?**

The report of a measured Claude API latency search, one that weighs many changes on an eval, follows the standard latency-optimization report skeleton called "What to hand back". Two items slot into it. A plot or table of every configuration goes under the results, where a configuration is one combination of model, effort and thinking. Either form is acceptable, provided every configuration appears. The options table, with one row per lever looked at, serves as the account of what was tried. On top of the skeleton, this report adds two sections: "the rules written beforehand" and "combinations by configurations".